A chat prompt in the terminal is the sign that the command-line chatbot from Claude Academy's course "Building with the Claude API" has launched successfully. To get there, navigate to the directory of this Model Context Protocol (MCP) project and run its `main.py` file. Learners on standard Python use this command:

```bash
python main.py
```

Those who use UV, the option the course recommends, type this one instead:

```bash
uv run main.py
```